**Q: When my pipeline gets a token through a Claude API federation rule, who is it acting as?**

It acts as the rule's `target`, the identity behind every token minted via that rule. When you create a rule with the beta endpoint `POST /v1/organizations/federation_rules`, the target is currently always a `service_account` target, and that service account must already exist in your organization:

```json
"target": {
  "service_account_id": "svac_01SDCCSbTxrXDpWc1phhtcfK",
  "type": "service_account"
}
```

If your code reads rules back from the API, check the returned `target`'s `type` before touching its other fields. A rule whose target `type` is `service_account` mints tokens that act as that service account.